**We send roughly 50 MB Messages requests to the Claude API today and are planning a move to a cloud platform. Will payloads of that size still fit?**

They won't. The first-party Claude API accepts Messages requests of up to 128 MB, but the cloud platforms have smaller limits:

- **Amazon Bedrock:** requests are limited to 20 MB.
- **Claude Models on Google Cloud (Google managed):** requests are limited to 30 MB.
- **Claude Platform on AWS, Claude Models on Google Cloud (Anthropic managed), and Microsoft Foundry:** Messages and Token Counting requests can be up to 32 MB.

A 50 MB request is over every one of those figures, including the 32 MB on the three Anthropic-operated platforms. Confirm the current value in your target platform's documentation before migrating.